**Python example: approval before any agent toolset call**

*Could someone paste a minimal Python snippet for an agent that waits for my OK on every built-in tool call? I learn best from code.*

In Claude Managed Agents (beta), put the policy in `default_config.permission_policy` on the `agent_toolset_20260401` entry when you create the agent. A policy placed there applies to every tool in the agent toolset. With the Python SDK, where `client` is your API client:

```python
agent = client.beta.agents.create(
    name="Coding Assistant",
    model="claude-opus-5-6",
    tools=[
        {
            "type": "agent_toolset_20260401",
            "default_config": {
                "permission_policy": {"type": "always_ask"},
            },
        },
    ],
)
```

The value `always_ask` makes each call wait for your approval. The same field accepts the other two policy types, `auto` (the server allows, denies or asks) and `always_allow` (no check).